**Q: We trim the last word off the partial text before asking Claude to resume an interrupted stream. I assumed we could then append the continuation to whatever the user already sees. Anything wrong with that?**

Appending will leave the display wrong. The word you trimmed was removed from your saved copy, but it was already shown, so it is still on the user's screen. When Claude (4.6 and later models, where this text-only resume method works) continues through the Messages API, it may start with that same word or choose a different one. Appended text could therefore follow a duplicate or leftover word. Build the joined reply from the trimmed saved text and the resumed text, then replace what is on screen with that joined reply.